The 1M rate limits and the media limit were both changed on the Claude API on March 13, 2026. The dedicated rate limits for the 1M token context window were removed for all supported models, which left standard account limits applying across every context length. The media limit, counted in images or PDF pages per request, went from 100 to 600. That higher figure applied when using the 1M token context window.